Ingrid, an engineering manager, sorts her organization's environment keys by workspace so that each team sees its own. A batch of records has no workspace value, and she has been filing those under "unknown".

In the Compliance API feed (`GET /v1/compliance/activities`), those keys are called environment access tokens; "environment key" is the Claude Console's name for them. The `environment_token_minted` and `environment_token_revoked` activities both have an optional `workspace_id`. It holds the tagged ID of the workspace that was given when the token was generated or revoked, respectively. The field is unset when no workspace was given, and that means the organization's default workspace, if it has one.

Ingrid relabels the blank group in her Python report:

```python
workspace = activity.get("workspace_id") or "default workspace (if any)"
```